**We're on Slack Enterprise Grid. A channel shared across our workspaces says "Claude is off in channels shared across your Slack workspaces". I already enabled Claude Tag on that channel's page, so why is the notice still there?**

The channel's own switch doesn't control that notice, so turning it on won't clear it. In a channel shared across workspaces in your Enterprise Grid, the notice means the **Respond in all channels** switch on the **Slack** page is off. An Owner or a Claude Tag admin fixes it at `claude.ai/admin-settings/claude-tag`: open the **Channels** tab under **Claude's access**, select the **Slack** row rather than the channel, and turn on **Respond in all channels**. Doing so also re-enables Claude in every other channel that inherits its switch from the **Slack** page.